**Q: What kinds of agents can actually do the delegated work in a Claude Managed Agents multiagent session?**

There are two kinds. In Managed Agents (beta, header `managed-agents-2026-04-01`), any subagent, and any agent inside a workflow run, is either predefined or inline. A predefined agent is one you created beforehand and listed in the `multiagent` block. An inline agent is never saved and gets defined at the moment work is handed out.

Neither kind is tied to one mechanism. Both can be used under `subagents`, where the session's agent delegates tasks itself, and under `workflows`, where a program written by the agent runs many agents in the background. These settings belong to the `multiagent_20261001` type, which Amazon Bedrock does not offer.